**Find tools in the Adobe Customer Journey Analytics plugin**

The Adobe Customer Journey Analytics plugin for Claude has eight find tools, meaning tools whose names start with `find_`. They form the largest prefix group among the 24 tools on the plugin's Claude marketplace listing, which gives them as follows:

```
find_DataViews
find_Dimensions
find_Metrics
find_Segments
find_CalculatedMetrics
find_Audiences
find_DateRanges
find_Projects
```